Planning Claude's Slack rollout, a semiconductor test lab drafts one configuration with 150 plugins for engineering and another with 120 different plugins for the quality team. A shared channel gets both. Each update succeeds, so the developer expects 270 plugins to be usable there.

Claude Tag has two separate plugin limits, both 200. The first applies to the Claude Tag API (beta, Claude Enterprise only): a request that adds a plugin to a Bundle can hold at most 200 distinct IDs, or it returns `400` with `plugin_limit_exceeded`. Both drafts pass.

The second applies to a session, which loads at most 200 plugins across all of its Bundles combined and then loads no more. A session using both Bundles stops at 200 of the 270. Get Bundle Plugins won't reveal this, because it doesn't show whether a plugin loads. The developer should keep the combined total at 200 or fewer.